**Element references can be unavailable**

An element reference, such as `ref_3`, lets Claude target a page element by its place in the page structure in the browser use tool (`browser_toolset_20260801`). References are best-effort. Virtualized lists, canvas-rendered interfaces and pages that re-render on scroll are highly dynamic and might not expose stable ones. On such pages Claude, on supported models such as Claude Opus 5.5 and Claude Sonnet 5.5, falls back to screenshots and clicks at coordinates.